A lab technician copies a reagent table out of a spreadsheet and into a chat. He has a habit of retyping every microgram sign by hand, because the pasted text has come out wrong before.

Claude Desktop v20.10192.0 (2026-12-29) reduced that chore. The release improved pasting from Word, Excel, PowerPoint, and web pages, so that symbols such as μ stayed right in many more cases. The improvement was not complete: some pastes could still change symbols, for example turning 25 μg into 25 mg. On that version, the technician can paste directly from Excel instead of retyping, but he should read the pasted text in the message box and check units and doses against the original before he sends it to Claude.